Two programs are involved when Ruby code uses a CLI sign-in for the Claude API: the `ant` CLI, which creates and renews the sign-in, and the `anthropic` gem, which reads it. If they read different config folders, the gem can keep failing with 401 even though the renewal went through. A developer in that position should compare the folders that each one uses, and the variable to inspect is `XDG_CONFIG_HOME`.